An administrator turned on `ENABLE_PROMPT_CACHING_1H` for a fleet of Claude Agent SDK agents. That variable requests the 1-hour cache lifetime on every request, so brief subagent calls now pay the higher 1-hour write rate too, although he only wanted it for the main conversation.

Claude Code offers a separate TTL control for each bucket of requests. The main conversation uses the `CLAUDE_CODE_PROMPT_CACHE_TTL` environment variable or the `promptCacheTtl` setting. Everything else, subagents included, uses `CLAUDE_CODE_SUBAGENT_PROMPT_CACHE_TTL` or the `subagentPromptCacheTtl` setting. Each takes `5m` or `1h`:

```bash
export CLAUDE_CODE_PROMPT_CACHE_TTL=1h
export CLAUDE_CODE_SUBAGENT_PROMPT_CACHE_TTL=5m
```

These per-bucket controls take precedence over `ENABLE_PROMPT_CACHING_1H`, so the subagent bucket returns to five minutes even if the broader variable stays set in his environment.